What happens to a running agent when a safety classifier declines its work? In Claude Managed Agents, the refused turn doesn't continue. It ends, and the session becomes idle. An application that relays a research agent's progress to a user learns of this from the `session.status_idle` event, which is the event that reports the refusal. The turn counts as refused when the `type` of `stop_reason` or the `type` of `stop_details` equals `refusal`, so the application should look at both.